**New to this. When I call the plugin marketplace endpoint, do I put the marketplace's name, like "engineering-tools", in the URL?**

Use the ID rather than the name. In the Claude API path `GET /v1/organizations/plugin_marketplaces/{marketplace_id}`, the `marketplace_id` path parameter is a string holding the plugin marketplace's ID, and those IDs start with the prefix `marketplace_`. An example is `marketplace_01HxQ3v9KpZ2mTn8RwLc4Ys7`, which gives this path:

```
/v1/organizations/plugin_marketplaces/marketplace_01HxQ3v9KpZ2mTn8RwLc4Ys7
```

A name such as `engineering-tools` comes back in the response's `name` field, next to the `id`. This Get Plugin Marketplace endpoint is part of the Plugins API, which only Claude Enterprise organizations can use.